**Q: I've installed Anthropic's TypeScript SDK, but I'm staring at an empty file. How do I get an object I can actually make Claude API calls with?**

Two lines do it. Import `Anthropic` from the package, then construct it:

```typescript
import Anthropic from "@anthropic-ai/sdk";

const client = new Anthropic();
```

The `client` constant is what you use for requests to the Claude API: you call `client.messages.create` and pass it a model, a token limit and a list of messages. In this basic form, `new Anthropic()` is called with empty parentheses and no API key appears in the file. Keep the key in an environment file like `.env.local`, because keys hardcoded in source files tend to leak through version control.